While reviewing a teammate's pull request for a hotel chain's support tool, Aiko notices that the same server issues access tokens to both guests and staff. She asks how the token tells them apart and what else belongs in it.

The Zoom plugin's customer support co-browsing guide, in the GitHub repository anthropics/knowledge-work-plugins, shows the JWT payload for the Zoom Cobrowse SDK:

```javascript
const payload = {
  app_key: process.env.ZOOM_SDK_KEY,
  role_type: role,  // 1 = customer, 2 = agent
  user_id: userId,
  user_name: userName,
  iat,
  exp
};
```

The distinguishing field is `role_type`: 1 marks a customer and 2 marks an agent, so a guest's token carries 1 and a staff member's carries 2. The `app_key` comes from the environment variable `ZOOM_SDK_KEY`. The `user_id` and `user_name` fields identify the person, while `iat` and `exp` hold the issue time and the expiry time.